One folder at a time, a hotel-booking developer pastes source into separate chats and merges the bug lists by hand in a spreadsheet. Claude Managed Agents multiagent orchestration (the `multiagent_20261001` type) covers this pattern: one orchestrator agent hands pieces of work to subagents.

Anthropic's defect-search benchmark, a 201-part Python corpus, shows a concrete layout to copy:

- The orchestrator was Claude Fable 5.2, Claude Fable 5.1, or Claude Opus 5.5, at `high` effort.
- One predefined agent served as the subagent, at its own model's default effort.
- That subagent was called once for each part, with up to 25 calls running at a time.
- Inline agents and dynamic workflows were turned off.
- A last session, with no subagents, assembled the findings.

For the hotel codebase, each folder becomes a part, and the closing session replaces the spreadsheet merge.